Plugin skills in Claude Code normally get the last part of their command from a folder under `skills/`. A single skill at the plugin's root has no such folder, so the text after the colon must come from somewhere else. When nothing is specified, Claude Code uses the name of the plugin's directory as a fallback. To get a command like `/my-plugin:review` from `my-plugin/SKILL.md`, set the frontmatter field `name: review`, which provides that entire final segment.